Sisense MCP provides nine dashboard tools, as listed in the Claude marketplace:

```
loadDashboard
createDashboard
addDashboardWidgets
removeDashboardWidgets
replaceDashboardWidgets
addDashboardFilters
addDashboardNarration
updateDashboardTitle
updateDashboardRowHeight
```

With this connector, a user can open an existing dashboard or build one from charts in the chat, then filter it or add an AI summary. Such dashboards are drafts in the chat and are never saved to Sisense.